"You don't lift people's voices and their stories in that format," Sachi Shenoy said of standard surveys sent at scale, which Shenoy also faulted for missing the real nuance. The available methods each gave something up: checkbox answers from hundreds of clients through multiple-choice questions, or real depth from only a handful through individual conversations. This was the research challenge at Pacific Community Ventures, where Shenoy is Chief Data Officer, as told in its Claude case study.